Hand-written JSON keeps drifting out of step with the code in a beekeeping record app. Each time the developer renames a field on the Java object that looks up a hive, the description sent to Claude has to be edited too.

The Anthropic Java SDK can build the tool definition from the class itself, provided that the class is declared top-level or `static` nested. Two rules govern the result. The class name, converted to snake case, becomes the tool name. The class's fields become the tool's parameters.

```java
@JsonClassDescription("Look up the last inspection of a hive")
static class GetHiveInspection {

    @JsonPropertyDescription("The label painted on the hive")
    public String hive;
}
```

Here the tool is named `get_hive_inspection` and takes one parameter, `hive`. The class joins a request through `MessageCreateParams.Builder.addTool(Class<T>)`, and `BetaToolUseBlock.input(Class<T>)` later parses the model's JSON parameters into a `GetHiveInspection` instance.